Ask one question first when Azure access checks out but no link results: do your own customers use Claude through your product? A yes means that a second linking attempt is off the table and your Anthropic account team is the next stop. Whatever the answer, leave the Azure setup alone, because access has been verified. This applies when the Verification Portal for Claude Platform verifies an Azure subscription but doesn't link it.